# Side by side: `bash` and `code_execution` on the Claude API

Both of these tools have names and schemas that the developer did not invent, yet they leave the application with opposite duties. The Claude API sorts tools into three categories by where the code runs, and these two sit in different ones.

| | `bash` | `code_execution` |
|---|---|---|
| Category | Anthropic-schema tool | Server-executed tool |
| Who runs the operation | Your application | Anthropic |
| Block in the response | `tool_use` | `server_tool_use` |
| What the block means | A request for you to act | A record of what ran and what came back |
| Do you build a `tool_result`? | Yes | Never |

**Tools that behave like `bash`.** The Anthropic-schema category also contains `text_editor`, `memory`, `computer` and `browser`. Anthropic publishes each schema, but the shell command, file edit, scratchpad memory operation, or desktop or browser action happens only when your code performs it. The execution model matches that of user-defined tools, the other client-executed category: a `tool_use` block arrives, your code runs, and a `tool_result` block goes back. What separates the two client categories is the author of the schema, which is Anthropic in one case and the developer in the other.

**Tools that behave like `code_execution`.** The other server tools are `web_search`, `web_fetch` and `tool_search`. Your part is to enable the tool in the request, and the server takes care of running it.

**A limit on the right-hand column.** A `server_tool_use` block usually describes work that is already complete when the response arrives. Two main exceptions exist. The server-side loop may have paused, which is reported as `pause_turn`, or the same turn may also call a client tool.